**Q: I assumed the commerce-builder eval command gives merchant and shopping agents the same fixed set of assertions. True?**

No, the set is agreed per suite. In Step 1 of `/author-commerce-evals`, from the commerce-builder Claude Code plugin in anthropics/commerce-agents, Claude shows you the case shape defined by the commerce-evals skill, illustrated with one example drawn from your own catalog. You then agree which of the case's `expected` fields, the outcomes a case asserts, this suite will use. A merchant suite uses the staged-change fields, while a shopping suite uses the cart fields, and each field is scored as the skill's scorer list says. The vocabulary is kept to what your agent exposes.